# The write-spec Skill in Anthropic's Product Management Plugin

Anthropic's GitHub repository anthropics/knowledge-work-plugins contains a product-management plugin, and one of that plugin's skills is write-spec. The skill is a set of written instructions that tells Claude how to produce a feature specification or a product requirements document (PRD), starting from a problem statement or a feature idea. Its usage line is:

```
/write-spec $ARGUMENTS
```

The argument hint shown for the command is "<feature or problem statement>".

Four situations are named as reasons to use it. A product manager may have a vague idea or a user request that needs to become a structured document. A feature may need scoping, with goals and non-goals written down. A team may need success metrics and acceptance criteria defined. Or a big ask may have to be broken into a phased spec.

The work proceeds in five numbered steps. Claude is told first to understand the feature, second to gather context from the user, third to pull context from connected tools, fourth to generate the PRD, and fifth to review and iterate on it with the user.

The document that comes out of the fourth step has eight sections:

1. Problem Statement
2. Goals
3. Non-Goals
4. User Stories
5. Requirements
6. Success Metrics
7. Open Questions
8. Timeline Considerations

Several of these sections match the skill's stated uses directly. Scoping is recorded under Goals and Non-Goals, acceptance criteria are attached to the entries under Requirements, and phasing for a large request appears under Timeline Considerations.